**Getting a fast tool's output back to Claude**

How does output reach Claude when a tool needs no background work? Consider `list_packages`, a tool that lists the packages in a repository and has its answer immediately. The application finds the request for it in the Messages API response, runs the tool, formats the output and returns it. Slow async tools work differently, since they begin with a running result and deliver a late result afterward. For the immediate case, two block types cover the exchange: Claude's request arrives as a `tool_use` block, and the application's reply is formatted as a `tool_result` block.